The newer tokenizer used by Claude 4.7 and later models is also the one in Claude Haiku 5.5. It turns a given text into approximately 30 percent more tokens than Claude Haiku 4.5 counts, with the exact increase depending on the content. The shape of requests and responses doesn't depend on the tokenizer, but anything measured in tokens shifts. Prompts need recounting, and `max_tokens` values and cost estimates need another look.